**Acceptance test plan for per-customer access tokens**

This plan covers an app that uses Linked billing (Claude Platform OAuth, a Beta Service) and runs agents in sandboxes with each customer's OAuth access token. It ends with the checks needed before turning off operator-only authentication, the default that lets the operator service account bill a customer without that customer's token.

**Test 1: the profile is correct.** Inspect `configs/customer.json` in the sandbox's configuration directory. It should read:

```json
{"version": "1.0", "authentication": {"type": "user_oauth"}}
```

Fail the test if a `client_id` appears, since the SDK would then look for a refresh token in the file and refresh by itself.

**Test 2: the client finds the profile.** Confirm that `ANTHROPIC_CONFIG_DIR` points to that directory and that `ANTHROPIC_PROFILE` equals `customer`. The Anthropic SDK, Claude Code and the Claude Agent SDK can each read the token from the profile's credentials file.

**Test 3: the token can't cross customers.** Send a request with customer A's token that names customer B's user profile. Expect `400 invalid_request_error`.

**Test 4: a replaced token stops working.** Refresh, wait a few minutes, and send a request with the earlier access token. Expect `401 authentication_error`.

**Test 5: every customer is ready.** Verify that your store has a refresh token for each linked customer and that requests with their access tokens succeed. The Claude Console doesn't verify either condition when you turn off operator-only authentication. It checks three things only: that the app has `billing:attribution`, that it has `offline_access`, and that it has a default workspace.